# Decision guide: which `usage` field answers your question?

Claude Managed Agents (beta) attaches a `usage` object to each session, including the one returned by Create Session (`POST /v1/sessions`). Its values are cumulative for the session. Match the question to the field.

| Question | Field |
|---|---|
| What duration is runtime cost priced on? | `usage.active_seconds` |
| How much input did the session consume? | `usage.input_tokens` |
| How much output did it generate? | `usage.output_tokens` |
| How many tokens came out of the prompt cache? | `usage.cache_read_input_tokens` |
| How many tokens went into 5-minute cache entries? | `usage.cache_creation.ephemeral_5m_input_tokens` |
| How many tokens went into 1-hour cache entries? | `usage.cache_creation.ephemeral_1h_input_tokens` |

**If you care about time,** `usage.active_seconds` gives the total seconds during which one or more of the session's threads had running status. It has `double` format, so it can be fractional.

**If you care about volume,** remember that the input and output counts span every turn. They describe the session as a whole and not its latest exchange.

**If you care about caching,** decide first whether you mean writes or reads. Writes are grouped by TTL, the time to live of a cache entry, so a total for cache creation requires adding the two ephemeral counters yourself. Reads arrive as one number.

With a session saved as `session.json`, this jq command pulls the values together and treats missing cache-creation counters as zero in the sum:

```bash
jq '{
  runtime: .usage.active_seconds,
  input: .usage.input_tokens,
  output: .usage.output_tokens,
  cache_read: .usage.cache_read_input_tokens,
  cache_written: ((.usage.cache_creation.ephemeral_5m_input_tokens // 0)
                + (.usage.cache_creation.ephemeral_1h_input_tokens // 0))
}' session.json
```